Lucía tests software for a food delivery service and is writing a checklist for the new support chat in its Android app, which runs Zoom Virtual Agent inside a WebView. Her list covers opening the chat and talking to it. She wonders what the app is supposed to do when the customer leaves.

The Zoom plugin in Anthropic's knowledge-work-plugins repository addresses this in its virtual-agent skill. The seventh and last step of the skill's Android WebView lifecycle reads: "Close view and clean references on exit." It names two actions, closing the view and cleaning references, and both are tied to exit. The step follows step six, where URL actions and handoff payloads are routed.

Lucía adds two lines to her checklist for the developers to confirm: on exit the view is closed, and on exit the references are cleaned.